**No more pasting agent logs into tickets**

At a company that makes warehouse barcode-scanner software, engineers copy their coding-agent conversations into bug tickets by hand. Half of them forget, and the developer who owns the ticket system wants to fetch those conversations programmatically.

The Compliance API covers this. It can list the sessions that an organization's users run in Claude apps and agents, such as Cowork and Claude Code, and retrieve each session's transcript. Both operations take a Compliance Access Key (`sk-ant-api01-...`) with the `read:compliance_user_data` scope.

A primary owner or organization owner creates that key in claude.ai, on the API settings page under **Organization settings**. A new key covers one organization unless it's created at admin.claude.com.

Capture depends on the Compliance API staying on. For Claude Enterprise organizations, local session transcript content isn't captured while it's off, and that content can't be recovered afterward.